**Q: First day with `anthropic-java`. How do I tell Claude Managed Agents what my agent is called, what instructions it follows and which tools it gets?**

All of that goes on the `AgentCreateParams` builder: `.name(...)` for the name, `.model(...)` for the model, `.system(...)` for the system prompt (the instructions), and `.addTool(...)` for tools. Hand the built params to `client.beta().agents().create(...)`:

```java
var agent = client.beta().agents().create(AgentCreateParams.builder()
    .name("Coding Assistant")
    .model(BetaManagedAgentsModel.of("claude-opus-5-6"))
    .system("You are a helpful coding assistant.")
    .addTool(toolset)
    .build());
```

Here `toolset` is a built `BetaManagedAgentsAgentToolset20260401Params`. Agents are persistent, so run this call once during setup, store `agent.id()`, and reference that ID from later sessions rather than creating an agent in the request path.